**Q: New here. When Claude first wants to use my calendar in a Slack channel, how does it ask? Will the whole channel see it?**

Only you will see it. The first time a task in a Slack channel calls for one of your personal connectors (tools you added to your own claude.ai account, such as a calendar or email), Claude Tag shows a prompt in the thread that is visible to you alone. The prompt offers three choices: **Allow**, **Allow with review** and **Don't allow**. The first two let Claude start the work, and the third declines that request. Claude asks by design before it begins using your connectors in a channel.